**Q: What address do I POST to if I want to change a Claude agent's system prompt and we're on the Anthropic-managed Google Cloud offering?**

Use the Update Agent endpoint of the Claude Managed Agents beta. On Google Cloud (Anthropic managed), its full URL is:

```
https://claude.googleapis.com/v1/projects/$ANTHROPIC_GOOGLE_CLOUD_PROJECT/locations/global/workspaces/$ANTHROPIC_GOOGLE_CLOUD_WORKSPACE_ID/invoke/v1/agents/$AGENT_ID
```

Three values are yours to fill in: the Google Cloud project, the workspace ID, and the ID of the agent to update. The host is `claude.googleapis.com`, not `api.anthropic.com`. Put the new prompt in the `system` field of the JSON body, which accepts up to 400,000 bytes of UTF-8 text, and include the header `anthropic-beta: managed-agents-2026-04-01`. Leaving `system` out preserves the existing prompt, while an empty string or null clears it.